Marcus, an events lead, asked Claude Tag in Slack to check a venue agreement against his team's checklist. One finding says the cancellation item is "not met," and he is about to reopen talks with the venue because of it. He remembers seeing a cancellation clause, though.

Findings from a Claude Tag document review are meant to be read before anyone acts on them, and the care should match the stakes. A note on an internal draft may need only a skim, while a finding that would restart a negotiation deserves a close look.

When a finding needs checking, the step is to ask Claude to show its work, in the same thread where the findings landed:

```text
@Claude show your work on the cancellation finding.
```

Marcus reads the answer before he writes to the venue.